**Gap in our Activity Feed between two dates**

*Compliance API was off for a week, on again now. Old events are there, new events are there, the week between is empty. Will it fill in?*

That week will stay empty. The Activity Feed, the Compliance API's record of organization-wide activity events, stops recording new activity while the API is off. Events from before the shutdown are kept, which explains why your older history is intact. When the Compliance API comes back on, recording picks up from that moment, and the activity that was missed can't be recovered.

Access Transparency events are handled differently. If your organization is enrolled, those events are still recorded during the off period, and the Activity Feed returns them once the API is on again.